**Q: A teammate says the `anthropic-version` header is mandatory when validating an external key through the Claude API. Is that right, and what value would I send?**

For this endpoint, the header is optional. Validate External Key (`POST /v1/organizations/external_keys/{external_key_id}/validate`), which tests an external key config against the customer's KMS, accepts `anthropic-version` as an optional string header. Anthropic's example requests do include it, with the value `2026-10-21`, both for `api.anthropic.com` and for Google Cloud (Anthropic managed). In curl, the header looks like this:

```bash
-H 'anthropic-version: 2026-10-21'
```

Use that line if you want your request to match the examples.